**Q: What value does my MCP server see in `Host` when traffic arrives over a Claude Enterprise MCP tunnel? I put the tunnel hostname in its allowed hosts and it still returns 421.**

The `Host` header holds the host and port of the route's internal URL, meaning the address where the tunnel's proxy reaches your server. A 421 tells you that the server refuses that header. Add the internal host together with its port to the server's allowed hosts, for example `docs-mcp.example.corp:8080`.

In the proxy's log, this case appears as `request completed` with status 421. The proxy passes the server's response along unchanged, so the setting to correct is on the MCP server.